Lena keeps an inventory table of every integration her university's IT group runs. She is adding receivers for Claude API organization events and wants columns that match what comes back when one is registered.

Calling `POST /v1/organizations/webhooks` creates an organization webhook endpoint, an HTTPS URL that receives event deliveries, and returns a `BetaNewOrganizationWebhookEndpoint` object. It has ten fields: `id`, `created_at`, `updated_at`, `name`, `description`, `disabled_reason`, `enabled_events`, `signing_secret`, `state` and `url`. Both `created_at` (when the endpoint was created) and `updated_at` (when it last changed) are RFC 3339 date-times such as `2019-12-27T18:11:19.117Z`.

Lena must store `signing_secret` on receipt, because no read returns it. The operation is in beta, needs `anthropic-beta: webhooks-2026-10-07`, must be turned on for her organization by Anthropic, and is unavailable with HIPAA readiness enabled.